**Who owns the conversation history?**

That question sorts out one part of a move to Claude Fable 5.2. If the answer is the Claude Agent SDK, Claude Managed Agents, claude.ai or Claude Code, this part needs no action. If the answer is your own code, because it builds the `messages` array, review what happens between requests: does it rewrite `system`, modify `tools` or touch earlier messages? Those edits, followed by resent thinking blocks, are what bring a 400 error from the prefix check.